The Gong connect form in Claude Tag has three fields. "Claude's access key" takes the access key from Gong. "Claude's access key secret" takes the access key secret from Gong. "Allowed websites" comes preset to `api.gong.io`. Since Gong gives each company its own API base URL, the admin also enters that URL under Allowed websites on the form's Advanced tab.